Remote Control is a setting found in Organization settings > Claude Code. In the new version of Claude projects, which is in public beta on Team and Enterprise plans, Claude starts a thread for each piece of work, and Remote Control must be on for those threads to run on a user's own computer. The setting is off by default on both Team and Enterprise plans.